Dmitri archives the text of Claude artifacts and wants to confirm that a saved copy is the same as the original. His first check fails every time: his hashing tool prints uppercase letters, and he saved the file in UTF-16.

The reference value comes from the Claude API compliance endpoint `GET /v1/compliance/apps/artifacts/{artifact_version_id}`. Its `md5` field is a string holding the MD5 of the artifact content, written in lowercase hex and computed on the UTF-8 encoded content. The hash matches the `content` field that the sibling `/content` endpoint returns.

To get a valid comparison, Dmitri takes the `content` value, encodes it as UTF-8, computes the MD5, formats the digest as lowercase hex, and compares that string with `md5`.